To talk to a different Claude model in a new or existing chat, look beside the send button, where the Claude app shows which model and effort level are selected. Clicking on the model name lets you choose a replacement. When the model you want isn't among the first choices displayed, further options are available behind the item labeled "More models".